A small team behind a crossword-clue generator keeps a "model info" panel in its admin dashboard. A script builds each link in the panel by appending a path to `platform.claude.com`. That worked for the link to the instructions Claude Opus 5 runs with in Anthropic's apps, but nobody could work out a path for the model's safety report.

The two documents sit on different hosts. The Claude Opus 5 system prompt, the one used on claude.ai and in the Claude apps, is listed in the Claude Platform release notes on platform.claude.com. The Claude Opus 5 system card, which covers safety evaluations and deployment decisions, is on www.anthropic.com. The panel should store both addresses in full:

```
System prompt: https://platform.claude.com/docs/en/release-notes/system-prompts/overview#claude-opus-5
System card:   https://www.anthropic.com/claude-opus-5-system-card
```

The `release-notes` segment in the first address marks the prompt, and the `www.anthropic.com` host in the second marks the card.